When several Claude Code sessions are working at the same time, you can look over the whole set in a desktop interface. Commands such as `/tasks` cover background items of the current session only, whereas this view spans all of your sessions. To get it, use parallel sessions in the Claude Code desktop app.